Halfway through preparing a board deck with Claude Duet, a nonprofit director on a Pro plan runs out of usage and assumes he must wait for the week to roll over. He may not have to. During the Claude Duet research preview, Anthropic adds full limit resets to the account to leave room for trying it. A limit reset refills both the five-hour session limit and the weekly limits.

Pro accounts get three, while Max and Ultra accounts get one. A reset takes effect when he chooses to use it, which he does in **Settings > Usage** on the web or in Claude Desktop. Any resets he hasn't used expire on December 15, 2026.